To confirm that misuse screening is active for a trivia-night question generator, a developer sends test prompts to Claude and then looks for a matching entry in the log of Anthropic's access to company data. Nothing appears, and he suspects screening is off.

An empty log proves nothing here. On Claude Platform, automated safety monitoring checks prompts and responses for misuse, and it produces no `anthropic_access` event. Those events are the Access Transparency record of a person at Anthropic viewing data, and this step is fully automated, with no person seeing the content.

The workspace's setup shows whether monitoring runs. It runs in every workspace with Anthropic-managed storage or Enterprise Frontier Safeguards (the option for an organization's own storage and review). It doesn't run in workspaces on Legacy Zero Data Retention (ZDR).